The review modes of the openshell-policy quickstart (anthropics/claude-quickstarts, NVIDIA OpenShell), namely `manual`, `auto-within-ceiling` and `claude`, share some fixed behavior. In every mode a proposal outside the ceiling, the signed limit on an agent's network access, is rejected. One the prover cannot decide is left for a person, and so is one that reaches a host and port in the profile's `revoked.txt`. No mode lets anything past the ceiling.